**Citations in the Claude API: answers that point to their evidence**

An answer drawn from a document is easier to trust when the reader can see the passage behind it. Citations in the Claude API provide this: Claude's answer arrives with quotes from the supplied documents and the location of each quote. They suit any app whose users want to double-check an answer. Consider a kitchen appliance store whose app answers questions about returns. When Claude says an opened blender can be returned within 15 days, the customer wants to see the policy sentence that says so, and the store wants to confirm it too.

A message sent to Claude is a list of blocks. The customer's question travels in a text block, which carries plain text. The policy travels in a document block, which carries a document such as a PDF or plain text. Adding `"citations": {"enabled": True}` to the document block turns the feature on. In Python, a plain-text policy looks like this:

```python
{
    "type": "document",
    "source": {
        "type": "text",
        "media_type": "text/plain",
        "data": returns_policy,
    },
    "title": "Returns policy",
    "citations": {"enabled": True},
}
```

Here `returns_policy` is a string holding the policy's text, and the value of `title` shows up in every citation of that document.

The response comes back divided into several text blocks, each holding part of the answer. A block whose words rely on the policy carries a `citations` list as well. A block that doesn't use the policy, such as `{"type": "text", "text": "Yes. "}`, has no such list.